**Confusing one from my Claude Desktop Auto mode gateway test: `not_requested` with `betas_disabled`, but `switch` is `on`. How can both be true?**

Something else on the device is taking priority. The device's own Claude Code managed settings, or a compliance policy, turn experimental betas off, and that takes priority over asking the provider behind your LLM gateway to review Auto mode actions. Look at what comes next among the `cli_api_auto_mode_server_check` lines in the diagnostic report. When a `requested` line follows, the session did ask for the review and you can ignore the `not_requested` line. When none follows, check whether the device's Claude Code managed settings set `CLAUDE_CODE_DISABLE_EXPERIMENTAL_BETAS`.